**A resumed request can pause too**

When the output is large compared to `max_tokens` or the server timeout, one continuation may not finish the turn. The client then repeats the same moves: the new complete blocks join the existing `assistant` message, the freshest token replaces the old one in `resumption.token`, and the request goes out once more. What keeps this cycle going in Resumable Messages (Claude API, beta) is a single signal, `stop_details.resumption` with the type `available`:

```json
"resumption": { "type": "available", "token": "Er0BCkYIBxgC..." }
```